**Q: New to Claude Cowork and I want to get the most from it. What should I set up?**

Set up connectors. A connector links Claude to an app, service, or data source you already use, and Claude Cowork is most powerful when it is connected this way. Cowork carries out multi-step tasks that you delegate, and connectors give Claude the tools to do that work. Slack, Google Workspace, and M365 are examples of tools that teams can connect. Think about which of your favorite apps, services, and data sources a task depends on, and connect those to Cowork.